An advisor who asks what Claude would need for a client review prep doc may hear about accounts, scheduled transfers and open account alerts that an unconnected system would add. That answer is the one place the missing system is named. Otherwise it leaves no trace: it isn't read, marked "pending", listed as a gap, offered as a connection or raised in the close, and the portfolio platform supplies the overlapping figures. The system is the custodian, such as Schwab, which the `/pre-meeting` skill in Anthropic's Claude for Financial Advisors plugin treats as optional.